**`user.tool_confirmation` grants permission and does not run a custom tool**

A `user.tool_confirmation` with `"result": "allow"` settles the permission question for a paused custom tool call in Claude Managed Agents (beta, `managed-agents-2026-04-01`). Execution stays with the client, which runs the tool and then returns the output in a `user.custom_tool_result` event. Both events are posted to `/v1/sessions/$SESSION_ID/events`.

The confirmation:

```json
{"events": [{"type": "user.tool_confirmation", "tool_use_id": "sevt_abc123", "result": "allow"}]}
```

The output, sent after the tool has run:

```json
{"events": [{"type": "user.custom_tool_result", "custom_tool_use_id": "sevt_abc123", "content": [{"type": "text", "text": "No linting errors found."}]}]}
```